**Working with NetSuite records through Claude**

Creating, getting and updating records, along with getting record type metadata, are the four actions named by the record tools in the Claude marketplace's NetSuite listing (claude.com/marketplace/plugins/oracle-netsuite). In the same order, the tool names are:

```
ns_createRecord
ns_getRecord
ns_updateRecord
ns_getRecordTypeMetadata
```

Each carries the `ns_` prefix that all tools in that listing share.